# Decision guide: computer use tool or browser use tool

Claude Platform has two tools for acting on a user interface. These questions sort out which one a project needs and how to begin.

**Does the whole task happen inside webpages?**
If so, the browser use tool is the closer fit. Its member tools (the individual tools in its bundle) read the page and act on it directly, and no full desktop environment is required. Filling in a web form and reading the result is a task of this kind.

**Does the task reach beyond the page?**
Choose the computer use tool when Claude has to work with a desktop, for example a native application window. It supplies screenshots plus mouse and keyboard control for autonomous desktop interaction.

**Is the agent built on Claude Managed Agents?**
The computer use tool isn't currently available there, so a design that depends on desktop control cannot get it from Managed Agents.

**Which platform serves the model?**
Computer use has stable status on all of these:

- Claude API
- Amazon Bedrock, including bedrock-runtime
- Claude Platform on AWS
- Claude Models on Google Cloud, in both the Anthropic managed and the Google managed offerings
- Microsoft Foundry

Platform status is separate from tool version. Which version of the tool a request may use depends on the model.

**Who executes the tool calls?**
For the `computer_toolset_20260801` toolset, the recommended start is the computer toolset class in the Python SDK or the TypeScript SDK, or a partner's integration. That class is in beta. The alternative is to write your own code that receives each of Claude's tool calls, performs it on the desktop, and returns the result.